The final `message_delta` event of a streamed Claude API response is the only event that carries `output_tokens_details`. That object holds `thinking_tokens`, the part of the billed `output_tokens` that Claude spent on thinking, its reasoning before the answer. No earlier event in the stream includes the object, so streaming code reads the thinking count from that last `message_delta` and from nowhere else.